**No `gh pr create` in the built-in `gh`. How does a pull request get opened?**

Through the REST API, since `gh api` is the one command that Claude Code's built-in `gh` supports. This call does the job of `gh pr create`:

```bash
gh api repos/{owner}/{repo}/pulls -f title='Fix' -f head='my-branch' -f base='main'
```

Leave `{owner}` and `{repo}` as written, because the built-in `gh` substitutes the values for the current repository. The built-in `gh` is what Claude Code can provide on self-hosted runners that use Anthropic-managed git and don't ship the GitHub CLI, and it needs Claude Code v2.1.287 or later in the runner image. Self-hosted environments are in public beta on Team and Enterprise plans.